**Service account workspace endpoints (Claude API, beta)**

Add Workspace To Service Account, List Workspaces For Service Account and Remove Workspace From Service Account manage the workspaces of a service account. The Claude API beta reference lists them, in that order, as:

```
POST   /v1/organizations/service_accounts/{service_account_id}/workspaces
GET    /v1/organizations/service_accounts/{service_account_id}/workspaces
DELETE /v1/organizations/service_accounts/{service_account_id}/workspaces/{workspace_id}
```

All three require an OAuth access token with the `org:admin` scope, and Admin API keys are not accepted.